**Am I reading this right: in the Zoom Users API you can add assistants to a user, but there's no listed call for adding schedulers?**

That's correct for the inventory in the Zoom plugin's Users API reference, part of Anthropic's knowledge-work-plugins repository. A user's assistants can be listed with GET, added with POST and deleted with DELETE at `/users/{userId}/assistants`, and a single assistant is deleted at `/users/{userId}/assistants/{assistantId}`. Schedulers have fewer operations. They can only be listed with GET and deleted with DELETE at `/users/{userId}/schedulers`, or deleted one at a time at `/users/{userId}/schedulers/{schedulerId}`. No POST is listed for schedulers.